# Troubleshooting the synthetic test data notebook

These entries apply to the Python recipe "Generate synthetic test data for your prompt template" in the Claude Cookbook (published August 16, 2024), which calls `claude-sonnet-5-5` with the `anthropic` SDK. In it, Claude writes a plan in `<planning>` tags before inventing values for a template's variables.

**A variable is missing from the identified list.** `extract_variables(prompt_template)` looks for names inside double curly brackets, using the pattern `r"{{([^}]+)}}"`. Check that the template string writes each placeholder like `{{DOCUMENTS}}` or `{{QUESTION}}`.

**The first content block is not the answer.** A response from the Claude API can start with a thinking block. Select by type instead of reading `response.content[0]`:

```python
message = next(block.text for block in response.content if block.type == "text")
```

**Editing the plan changed nothing.** The recipe edits the plan by string replacement:

```python
planning_text = planning_text.replace(
    "each with a question and answer format",
    "each with a question and answer format and associated number.",
)
```

The wording of the plan can differ from run to run, and the replacement does nothing when the first string is absent. The plan printed in the recipe's sample run, for instance, says "with headings or Q&A format". Print `planning_text` and rewrite the call around the words it really contains.

**The printed plan stays the same after another run.** This is deliberate:

```python
planning_match = re.search(r"<planning>(.*?)</planning>", result, re.DOTALL)
if planning_match and not planning_text:
    planning_text = "<planning>\n" + planning_match.group(1).strip() + "\n</planning>"
```

The plan found in the reply text `result` is re-wrapped and saved only while `planning_text` is unset, which protects an earlier or edited plan. To capture a fresh one, set `planning_text = None` before generating again.